**Q: My board will ask how soon AI could change anything for us. Does Anthropic's retail guide paint a near-term picture?**

It does, as a vision of what could happen and not a guarantee. Anthropic's Enterprise AI Transformation Guide for Retail says a retail organization could look different six months on, and it offers three scenarios. Customer service might handle peak holiday volumes without adding temporary staff. Category managers might make buying decisions informed by AI-powered demand forecasts that account for thousands of variables. Or marketing teams might generate personalized content for hundreds of customer segments, with conversion rates improving because the messaging is better targeted.